**The worker token signing key**

The signing key for workers' tokens in self-hosted Claude Managed Agents needs replacing if you rotated an encryption key that might have leaked, because whoever has the earlier key and an old backup can still sign those tokens. Do it during the upgrade, immediately after the database backup. Stop every server; on Docker Compose, run `docker compose stop cma-server` from the old Compose directory (`cma-onprem` on 0.15.0 or earlier). Then run:

```sql
DELETE FROM store_config WHERE key = 'worker_token_key';
```

The new release creates another key when it starts.